**Three researchers, one approval dialog: which one is asking?**

*Our UI shows a single approval pop-up, but the coordinator in our Claude Managed Agents session (beta) runs three research subagents in parallel. Can one listener feed that pop-up and still label who asked?*

Yes. In a multiagent session each subagent runs in its own thread, a context-isolated event stream with its own history. When one of them needs your client, for a tool approval or a custom tool result, the request is cross-posted to the primary thread, so the session stream you already read carries all of them. Each cross-posted request has a `session_thread_id` identifying the thread it originated in. Use that value for the label in your dialog; it isn't needed in the reply, which the server routes by the call's id.